Planning headcount for a property-maintenance ticket assistant, a product manager budgets no time for billing questions. Landlords will pay Anthropic for their Claude usage, so she assumes that Anthropic will answer them.

With Linked billing, a beta feature of Claude Platform OAuth, the company that runs the app supports its customers for everything about the app, including the Claude usage billed to them. Anthropic gives those customers only the approval page and the Linked platforms page in their Claude Console. Every other question about the app comes to her team, so the product should tell landlords how to reach it.

Her launch plan also needs an early review of the Linked Billing Beta Terms, which set out how customers are charged. The company accepts them when it creates its OAuth app.